**Combining automatic and explicit `cache_control`**

Automatic caching (a `cache_control` field at the top level of a Claude API request) and explicit markers (`cache_control` on individual content blocks) can appear together in one request. Two combinations are refused with a 400. The first is a request whose explicit markers already fill all 4 breakpoint slots, since the automatic breakpoint needs a slot too. The second is an explicit marker on the last block whose TTL, the cache lifetime, does not match the TTL of the top-level field.